A self-set spend limit on Claude Platform on AWS, whether for the organization or a workspace, makes requests fail with HTTP 400 when usage reaches it. That status differs from the HTTP 429 returned at the monthly spend cap of the usage tier. Requests go on failing until you raise the limit, remove it, or the next month starts at 00:00 UTC on its first day.